**`truncated`** on a `text` block in Claude Compliance API local session messages defaults to false and is true in four cases:

- The text was shortened by the server's fixed per-string bound, approximately 1 MiB.
- Ancillary content the block carried, such as citations, was omitted.
- The block stands in for a non-text block whose content is not shown.
- The block is an explanatory marker the server inserted, with its text enclosed in square brackets, for example before client-asserted history.

No request parameter raises the per-string bound.